The integration tests of a brewery's stock-ordering system run against a fake server that plays back canned Claude replies. With the Java and Ruby services due for an upgrade, the developer wonders whether those recordings must be redone now that some label types have vanished from the libraries.

This particular change leaves them valid. In the Claude SDKs for C#, Go, Java, PHP, and Ruby, the move to API version `2026-10-21` alters how a required field with only one possible value is represented. Such a field used to have its own enum type, a named set of allowed values, containing a single member. It is now a constant, and the enum type has been deleted. What the SDK sends and reads as JSON is the same, so the edits for this change belong in the source code that named those types.